Someone who finds a hook, skill or demo from the Anthropic DevRel team inspiring and wants to take it further is pointed toward a repository of their own. Building on the idea there is what the team calls the best thing to do, while pull requests from outside Anthropic may be closed without review. That guidance appears in the CONTRIBUTING.md file of the GitHub repository anthropics/claude-code-playground.